The Padlet connector appears in the Claude marketplace under the tagline "Create and manage padlets". Padlets are the collaborative boards of Padlet, a visual board platform. The connector links the user's own Padlet account through OAuth, an authorization protocol. Once the account is linked, the user can work with their padlets directly in conversation with Claude.